A `switch (event.type)` limited to `agent.custom_tool_use` and `session.status_idle` leaves approval requests from built-in and MCP tools unanswered in Claude Managed Agents. Those calls arrive as `agent.tool_use` and `agent.mcp_tool_use`, and they need their own `ask` branch that sends a `user.tool_confirmation`. In this TypeScript SDK example (beta namespace), you write `approve`, and it should deny when nobody is watching the run:

```typescript
case "agent.tool_use":
case "agent.mcp_tool_use":
  if (event.evaluated_permission === "ask") {
    await client.beta.sessions.events.send(session.id, {
      events: [
        {
          type: "user.tool_confirmation",
          tool_use_id: event.id,
          result: (await approve(event)) ? "allow" : "deny",
        },
      ],
    });
  }
  break;
```